**Maryland Community Compass: is anyone actually using it?**

Yes, according to the platform's own listing in the Claude marketplace. That listing reports that since December 2025, Maryland Community Compass has served tens of thousands of users. Over the same period, it says, the platform has helped guide millions of dollars in state funding. Both figures are the listing's claims, and they are given as rough magnitudes without exact counts. Maryland Community Compass is the State of Maryland's free neighborhood development platform, built by the Maryland State Innovation Team in partnership with Anthropic.